**Header or body: where a vault credential's placeholder is replaced**

For an environment variable credential in an Anthropic vault, two parts of an outbound request are reported separately as places where the placeholder may be substituted. Request header values are covered by the Boolean `header`. The request body is covered by the Boolean `body`. A Terraform configuration reads both flags from `auth.environment_variable.injection_location` on the `anthropic_beta_vault_credential` data source, supplied by the Anthropic Terraform provider in its public beta.

```
auth.environment_variable.injection_location.header
auth.environment_variable.injection_location.body
```